**My Managed Agents subagents keep ignoring our "don't touch the migrations folder" rule and return reports in random layouts. The coordinator knows all this. What gives?**

The coordinator knows it; the subagents were never told. In a Claude Managed Agents multiagent session (beta), each subagent runs in a context-isolated thread and sees none of the coordinator's conversation. The threads share the container and its filesystem, which makes it easy to assume they share more.

Every delegated task has to carry what the subagent needs: the paths to work on, the constraints, and the report format. Tell the coordinator in its `system` prompt to include them each time. A complete task reads like: "Review `src/billing/`. Do not edit `migrations/`. Report each finding as file:line with a suggested fix."